Writing IAM policies for an agent application on Amazon Bedrock starts with separating two jobs: sending signed requests, and running sessions. With Claude Managed Agents (in beta there), the role that does the first job needs different permissions from the role that does the second, so a policy written for one should not be assumed to suit the other. AWS's guide to Claude Managed Agents spells out what both require. When reading it, note that the feature has its own `bedrock:` IAM actions.